**`ZoomVideoSDKShareStatus` values and what to do with them**

`ZoomVideoSDKShareStatus_Start`, `ZoomVideoSDKShareStatus_Resume` and `ZoomVideoSDKShareStatus_Stop` are the share statuses handled in the screen share pattern of the Zoom plugin's `video-sdk/windows` skill for the Zoom Video SDK for Windows. Start or Resume leads to subscribing the share canvas to the window `shareWindow_` with `ZoomVideoSDKVideoAspect_Original`. Stop leads to unsubscribing. The code runs in `onUserShareStatusChanged`, where `pShareAction` is the share action and `status` comes from its `getShareStatus()`.

```cpp
if (status == ZoomVideoSDKShareStatus_Start ||
    status == ZoomVideoSDKShareStatus_Resume) {
    IZoomVideoSDKCanvas* shareCanvas = pShareAction->getShareCanvas();
    if (shareCanvas) {
        shareCanvas->subscribeWithView(shareWindow_,
            ZoomVideoSDKVideoAspect_Original);
    }
}
else if (status == ZoomVideoSDKShareStatus_Stop) {
    IZoomVideoSDKCanvas* shareCanvas = pShareAction->getShareCanvas();
    if (shareCanvas) {
        shareCanvas->unSubscribeWithView(shareWindow_);
    }
}
```